**Keeping Cowork's kernel module loaded across reboots**

If you ran `sudo modprobe vhost_vsock` to get Cowork working in the Claude desktop app on Linux (beta), that fix ends with the current boot. Cowork, which handles longer agentic work in a virtual machine, needs the `vhost_vsock` module whenever you use it. To have the system load the module each time it starts, write the module's name into a configuration file:

```bash
echo vhost_vsock | sudo tee /etc/modules-load.d/vhost_vsock.conf
```

The file that makes the load happen on every boot is `/etc/modules-load.d/vhost_vsock.conf`.